**The organization as the home of a user profile**

Every Claude Platform user profile, the record that stands for one end customer, is created inside an organization. Several rules about its `uprof_` ID follow from that origin.

Four environments examine the ID whenever a request arrives: the Claude API, Claude Platform on AWS, Claude Models on Google Cloud (Anthropic managed), and Microsoft Foundry deployments hosted on Anthropic. A failed examination produces status `400` with error type `invalid_request_error`. A malformed ID is the simplest cause. An ID that is perfectly formed can fail too, because the check also considers where the profile came from.

Outside Microsoft Foundry, the check can fail when the request comes from one organization and the profile from another. Common ownership does not remove the problem. A company might run one organization on the Claude API and a second on Claude Platform on AWS, and a profile created in the first can be refused on requests from the second. The Anthropic account team can arrange for one organization to share its user profiles with the other.

On a Foundry deployment hosted on Anthropic, the relationship takes the form of a link. The organization that holds the Foundry resource has to be linked to the one that created the profile, and a missing link can bring the same `400`.

The Claude Agent SDK and Claude Code follow the same principle. They send the ID as an `anthropic-user-profile-id` custom header, and the process must authenticate with a credential from the organization that created the profile. A claude.ai login is not a substitute. That header covers the entire process, so each end customer needs a separate process. On Amazon Bedrock, teams using these two tools should contact their account team instead.